Web fetch content on the Claude API converts to tokens at these typical sizes:

| Content | Size | Approximate tokens |
| --- | --- | --- |
| Average webpage | 10 kB | 2,500 |
| Large documentation page | 100 kB | 25,000 |
| Research paper PDF | 500 kB | 125,000 |

The figures are examples rather than fixed amounts. They matter because the web fetch tool has no fee of its own, which leaves these tokens as the whole cost of fetching.